At a recently merged company, an operations lead finds that two style guides disagree, and he dreads getting back a list of bare questions. The guideline-generation skill in Tribe AI's Brand Voice plugin for Claude Cowork tells Claude to raise an open question for any ambiguity that cannot be resolved, in this format:

```markdown
### High Priority (blocks guideline completion)
1. **[Question Title]**
   - What was found: [conflicting or incomplete info]
   - Agent recommendation: [suggested resolution with reasoning]
   - Need from you: [specific decision or confirmation needed]
```

High Priority marks the questions that block guideline completion. Every open question must include an agent recommendation, meaning a suggested resolution with its reasoning. The stated aim is to turn ambiguity into "confirm or override", never a dead end. His team can accept the suggestion on the two guides or choose differently.